# Code review: a "files per user" metric from List User Activity

The change reads rows from `GET /v1/organizations/analytics/users` (Claude Enterprise plan, `read:analytics` scope), requested over a date range with `starting_date`. The submitted Python:

```python
def file_stats(row):
    chat = row["chat_metrics"]
    return {
        "exact_user_uploads": chat["distinct_files_uploaded_count"],
        "google_drive_downloads": row["connector_file_download_count"],
        "approx_artifacts": chat["distinct_artifacts_created_count"],
        "approx_projects": chat["distinct_projects_created_count"],
    }
```

**Comment 1.** The key `exact_user_uploads` misdescribes the field. `distinct_files_uploaded_count` counts distinct files linked to the user, which takes in their uploads and also images that Claude's tools return while it works. It usually omits files that Claude delivers to the user in Chat. An image or PDF uploaded while code execution and file creation is on often counts as two files, and long text pasted into Chat usually adds one. Over a range the value is approximate, with typical error under 2%.

**Comment 2.** `connector_file_download_count` cannot measure Google Drive. It and `connector_file_upload_count` count completed connector file downloads into, and uploads from, any product. Content that a connector takes or returns inside a tool call does not count, and that rule leaves out the Google Drive, Gmail and Microsoft 365 connectors. Transfers made on a day when the user did nothing else are not reported.

**Comment 3.** The `approx_` prefixes are wrong. Both `distinct_artifacts_created_count` and `distinct_projects_created_count` are exact in date-range mode. Each creation falls on exactly one day, so the per-day counts cannot overlap and their sum is the exact number of distinct creations.

Suggested revision:

```python
def file_stats(row):
    chat = row["chat_metrics"]
    return {
        "approx_linked_files": chat["distinct_files_uploaded_count"],
        "connector_downloads": row["connector_file_download_count"],
        "artifacts_created": chat["distinct_artifacts_created_count"],
        "projects_created": chat["distinct_projects_created_count"],
    }
```

The first two values can be null, so callers must handle `None`.